**Do the SDK helpers for Claude's memory tool handle logins and user separation, or is that on me?**

That part is yours. Four SDKs (Python, TypeScript, Java and C#) provide helper classes or functions for implementing the backend of the Claude API memory tool, the client-side tool through which Claude keeps files in `/memories` across conversations. The helpers assist with the backend, but the reference implementations have no built-in access control.

When more than one person uses the system, implement two things in your tool handlers: a separate memory directory for each user, and authentication. Whichever of the four languages you choose, plan for that work. Secrets such as API keys, passwords and tokens must never be stored in any of those directories.